**Parsing a list of federation issuers**

Code that reads an organization's federation issuers from the Claude API should expect an object at the top level, not a bare array. The issuers sit inside that object as an array of `FederationIssuer` items under `data`. Beside them is a pagination cursor that may be either a string or null, so the parser has to allow for both; this field is `next_page`. That two-field object is what List Federation Issuers (`GET /v1/organizations/federation_issuers`) returns.